**At which sync does `setup.skip: false` belong when I swap CAs or fix a tunnel ID?**

*I know that setup has to run once for these changes. I run the Claude Enterprise MCP tunnel stack on Argo CD with our own CA, and I'm unsure about timing.*

Each change has a designated sync. For a new CA, it's the sync inside the procedure for replacing your own CA. For a new tunnel ID or domain, it's the sync that corrects a wrong MCP tunnel domain or ID.

Make it a full sync with `setup.skip: false`, so that the setup component runs, and afterward set the value to `true` again. Timing matters because the component can't check your CA or domain against the tunnel, so a run can leave pods with an untrusted certificate.